The data-visualization skill in Anthropic's Data Analyst plugin (anthropics/knowledge-work-plugins) finishes its line, bar and histogram patterns in the same way. Each one hides the top and right spines, the border lines of the matplotlib axes, and then calls `plt.tight_layout()` before saving at dpi 150 with a tight bounding box. The histogram version reads:

```python
ax.spines['top'].set_visible(False)
ax.spines['right'].set_visible(False)

plt.tight_layout()
plt.savefig('histogram.png', dpi=150, bbox_inches='tight')
```